The `wix-stores-discount-profit-calculator` skill ships in WiX Stores Sales & CRO - Automations.app, a Claude marketplace plugin. For Wix Stores offers it calculates two figures: break-even conversion and contribution profit. The offer types it names are percentage coupons, free shipping thresholds, bundles and no offer at all. The skill also compares expected orders and checks discount stacking.